Eighteen months after buying a healthcare services business, a deal lead suspects that growth is slowing. A single month's report cannot show it, and he also wants to compare results with the case his team underwrote.

The last step of the portfolio-monitoring skill in Anthropic's anthropics/financial-services repository is trend analysis, and it applies if multiple periods are provided. In that case the skill has Claude do three things. It charts key metrics over time, namely revenue, EBITDA and cash. It identifies trends as accelerating, decelerating or stable. It compares performance against the underwriting case.

The deal lead should therefore provide financial packages for several periods. His suspicion corresponds to the "decelerating" label, and the comparison with the underwriting case addresses his second question.